**`created_at` and `updated_at` in `anthropic_rbac_group`**

`created_at` and `updated_at` are the two timestamp attributes of the `anthropic_rbac_group` data source in the Anthropic Terraform provider, which is in public beta. Each is a read-only string in the RFC 3339 timestamp format:

```
created_at (String)
updated_at (String)
```

The first records when the RBAC (role-based access control) Group was created, and the second records when the group was last updated.